**Approved by Anthropic, but the EFS features aren't `active`**

*My customer applied to Anthropic for Enterprise Frontier Safeguards (EFS) and says they were approved. The features on their profile haven't flipped. Bug?*

Approval is only one of two conditions. The `storage`, `cmek` and `human_review_exemption` features all become `active` after Anthropic approves the customer and the customer accepts the EFS terms in the Verification Portal, so ask whether they've accepted. Meanwhile, retrieve the user profile on a schedule, for example with the Python SDK:

```python
client = anthropic.Anthropic()

profile = client.user_profiles.retrieve(profile_id)

print(profile.programs)
```

The next step after the three features are `active` is to set up the customer's bucket and key.